**Reviewing prompt wording while cutting Claude API input tokens**

After documents, tool schemas and images have been considered, the prompt's own text remains a source of input cost on the Claude API. Reviewing it calls for a catalog of outdated patterns and ends with a written report plus a proposed diff. That job belongs to the `prompt-audit` subcommand of `/claude-api`, whose pattern tables are the reference for dated text. Skipping it is reasonable when two conditions hold together: there is little prompt text, counting skills and tool descriptions, and an audit happened recently.